A 7-10 year forecast, 20-30% initial growth and a 12-15% weighted average cost of capital (WACC) describe the recommended setup for valuing a high-growth technology company with a discounted cash flow (DCF) model. Such a model should also show margins expanding significantly over time and build in unit economics, for example user counts and average revenue per user (ARPU). This guidance is one of the common variations listed in the dcf-model skill of Anthropic's anthropics/financial-services GitHub repository.